**Five stages from manifest to testing**

A Claude Code plugin can be taken from design to testing in five stages, each paired with guidance. Manifest and layout come first, supported by plugin-structure. Commands, agents, skills and hooks are added next, with every skill in the toolkit contributing. Model Context Protocol (MCP) servers are then integrated with help from mcp-integration. Hooks and validation add automation through hook-development and its utility scripts. Testing and validation close the sequence, which is the development workflow laid out by Anthropic's plugin-dev toolkit.